A vendor of sales-call summarization software builds on Claude Platform on AWS. One large client says it prefers to supply its own storage and key for the safeguards program, and its cloud engineer offers to provision both this afternoon so they're ready early.

The vendor should ask the engineer to wait. When a company offers Enterprise Frontier Safeguards (EFS) to customers, a customer can have its own bucket and key. On Claude Platform on AWS and on Claude Models on Google Cloud (Anthropic managed), the steps for that setup come from the Anthropic account team of the company offering EFS.

The order is specific. The vendor first asks its account team for the steps, and it does so before the customer creates anything, whether bucket or key. With the steps in hand, the vendor and the client's engineer can follow them.